Citations to the underlying legislation, case law, and guidance let an accountant see what a tax answer rests on. One assistant in the Claude marketplace says that it supplies such citations with a fully researched answer, which it grounds in authoritative sources and in the user's firm's own knowledge base. That claim is made by Revax about its AI tax research assistant.